# Permanence and voice in public review replies

A reply to an online review is public, it is signed, and it lasts. The review-reputation skill in Anthropic's Small Business plugin builds several of its rules on those properties.

Permanence explains the approval rule. The skill states that "A public response cannot be taken back," and so each response Claude writes is a draft that gets posted only once the business owner has read it.

The signature explains the attention to voice. Because the text goes out under the owner's name, Claude is instructed to read the plugin's `shared/voice-profile.md` file before drafting. The skill ranks a guessed voice as a worse error in review replies than in any other part of the plugin.

Visibility explains why the skill judges a reply by its effect on later readers. Consider its example of a poor answer to a negative review:

> We're sorry you feel this way. Our records show the technician arrived
> within the scheduled window and our policy clearly states that parts
> orders can take 5-7 business days. We pride ourselves on customer service
> and hope you'll give us another chance.

The skill's objections are that this is defensive, that it cites policy to someone who is upset, and that every future customer who comes across it will read a rebuttal.

Praise can be mishandled in front of the same readers. When "Thanks for the 5 stars!" is copied under fourteen reviews in a row, anyone scrolling past concludes that the responses are automated. The skill asks for a brief, specific note, plainly from a person, that picks up what the customer mentioned, as in: "Thanks Dana. Marcus said the crawlspace was a tight one — glad it's running right. Give us a shout when it's time for the fall check. — Ray"